"Why do long conversations use more tokens, and do I have to write my own summarizer?" An engineering manager at an online bookshop asks this after one of her developers proposes a script that condenses chat history by hand.

In Claude Code, token costs scale with context size: the more context Claude processes, the more tokens are used. Claude Code already applies two optimizations automatically. Prompt caching reduces costs for repeated content such as system prompts. Auto-compaction summarizes conversation history when it approaches the auto-compact window, the threshold at which Claude Code condenses older history to free space.

The proposed script would duplicate what auto-compaction does. The team can lower per-message costs further by keeping context small, for example by running `/clear` when moving to unrelated work.